**Where Claude Code's companion model variables take effect**

The `_NAME`, `_DESCRIPTION`, and `_SUPPORTED_CAPABILITIES` companion variables, such as `ANTHROPIC_DEFAULT_OPUS_MODEL_NAME`, customize a pinned model's label, description, and declared features in Claude Code. All three take effect on third-party providers such as Amazon Bedrock, Google Cloud's Agent Platform, and Microsoft Foundry. Two of them, `_NAME` and `_DESCRIPTION`, additionally work when `ANTHROPIC_BASE_URL`, the variable that changes where requests are sent, points to an LLM gateway.